**We have a few dozen workspaces in our Claude organization and I want to print all the active ones. Do I have to write my own pagination loop in Python?**

You don't. The Anthropic Python SDK returns an iterator from the Admin API's list call, and it requests further pages as you loop:

```python
import anthropic

client = anthropic.Anthropic()

workspaces = client.organization.workspaces.list(limit=10, include_archived=False)

for workspace in workspaces:
    print(f"{workspace.id}: {workspace.name}")
```

Here `limit=10` is the page size, not a ceiling on results, so the loop continues past the first ten workspaces. The call needs Admin API credentials; this example reads an Admin API key from `ANTHROPIC_API_KEY`. List Workspaces leaves out the organization's default workspace unless you pass `include_default=true`.